**Audit logging for `/v1/organizations/external_keys`**

The routes under `/v1/organizations/external_keys` manage encryption key registrations on Claude Models on Google Cloud (Anthropic managed), and Google Cloud records them in Admin Activity audit logs. This applies to the whole group: create, update and delete, and also the get and list reads. It is an exception to the general pattern for the `claude.googleapis.com` service, where a route's audit log type is Data Access unless stated otherwise.